**Q: What are the steps, start to finish, for adding MCP to a Claude Code plugin?**

The mcp-integration skill in the plugin-dev plugin gives a nine-step workflow for adding a Model Context Protocol (MCP) server:

1. Choose the server type: stdio, SSE, HTTP or ws.
2. Create `.mcp.json` at the plugin root with the configuration.
3. Use `${CLAUDE_PLUGIN_ROOT}` for all file references.
4. Document required environment variables in the README.
5. Test locally with the `/mcp` command.
6. Pre-allow MCP tools in the relevant commands.
7. Handle authentication, by OAuth or tokens.
8. Test error cases such as connection failures and auth errors.
9. Document the MCP integration in the plugin README.